A heat map of the files that Claude Code reads most often is the goal at a weather-data company. The Python script indexes `block["input"]["file_path"]` and crashes, because `input` is not a dictionary.

In a local session transcript from the Compliance API (Claude Enterprise organizations), each `data` entry has type `compliance_local_session_message` with the fields `id`, `role`, `model`, `created_at`, `provenance`, and `content`. A tool call is a `tool_use` block in an assistant message, and its `input` is a JSON-encoded string such as `"{\"file_path\":\"tests/auth_test.py\"}"`. It has to be decoded first. The tool's output sits in a user message as a `tool_result` block, whose `tool_use_id` matches the call's `id`.

```python
import json

calls = {}
for message in response["data"]:
    for block in message["content"]:
        if block["type"] == "tool_use":
            calls[block["id"]] = block
        elif block["type"] == "tool_result":
            call = calls.get(block["tool_use_id"])

example = json.loads("{\"file_path\":\"tests/auth_test.py\"}")
```